**Finding the header for the core Zoom Video SDK for Linux names**

A C++ program that needs session event callbacks in the Zoom Video SDK for Linux uses `IZoomVideoSDKDelegate`, and that class comes from `zoom_video_sdk_delegate_interface.h`. The SDK's main singleton object, `IZoomVideoSDK`, is found in `zoom_video_sdk_interface.h`. For `CreateZoomVideoSDKObj` and its counterpart `DestroyZoomVideoSDKObj`, the file to include is `zoom_video_sdk_api.h`. These pairings are given by the Zoom plugin in Anthropic's knowledge-work-plugins repository.

```cpp
#include "zoom_video_sdk_delegate_interface.h"
#include "zoom_video_sdk_interface.h"
#include "zoom_video_sdk_api.h"
```